While drafting a methods paragraph, a doctoral candidate has to describe what her one-function analysis of RNA and surface protein data did once the poor-quality cells were removed.

She ran `analyze_citeseq` from the totalVI CITE-seq reference in the scvi-tools skill of Anthropic's Bio-Research plugin. After quality control, it saves counts to `layers["counts"]` and subsets to highly variable genes chosen with `flavor="seurat_v3"`. It then sets up and trains totalVI, the joint RNA and protein model:

```python
scvi.model.TOTALVI.setup_anndata(
    adata,
    layer="counts",
    protein_expression_obsm_key="protein_expression",
    batch_key=batch_key
)
model = scvi.model.TOTALVI(adata, n_latent=n_latent)
model.train(max_epochs=200, early_stopping=True)
adata.obsm["X_totalVI"] = model.get_latent_representation()
```

Alongside that latent space, it stores normalized RNA in `layers["totalVI_normalized"]` and denoised protein in `obsm["protein_denoised"]`. Finally it computes neighbors on `X_totalVI`, a UMAP and Leiden clusters.